**Sending a whole comic book at once**

A developer building a comic translation tool tested it on claude.ai and could attach only 20 pages per turn. Assuming that cap was universal, he wrote code to split each 80-page volume into four calls.

The Claude API allows more. One request can carry up to 600 images, or 100 on models with a 200k-token context window, so 80 pages fit in either case. The 20-image figure belongs to claude.ai.

Going past 20 images in an API request does trigger a tighter dimension limit on every image in it. Images over that limit are rejected with an `invalid_request_error` mentioning "many-image requests". Resizing each page so neither side exceeds 3,000 px stays under it on all platforms. Total request size, capped at 128 MB on the first-party Claude API, can also be reached before the image count.